Onboarding buddy is an agent idea from the Agent SDK workshop (anthropics/agent-sdk-workshop). Its job is to help new hires find docs, people and next steps. It draws on three tool categories from the workshop's existing tool library, `knowledge`, `schedule` and `memory`, so no new tool has to be written for it. A single sub-agent, `researcher`, is paired with it.